**Inbound is closed by default; outbound limits are opt-in**

The two traffic directions start differently when an MCP tunnel (Claude Platform, research preview) is installed with Helm. Ingress to the proxy pod is denied from the outset, through `networkPolicy.ingress.enabled: true`. Restricting egress is your choice. If you make it, describe the upstream MCP servers by pod label selector or CIDR range in `networkPolicy.egress.mcpServers`; the path from cloudflared to the tunnel edge is allowed by its own value, `networkPolicy.egress.cloudflaredEgressCIDRs`. The switch for the restriction is `networkPolicy.egress.enabled: true`.